# Waiting, paused, retrying, ended or gone: reading session webhooks

A session in Claude Managed Agents is a long-running interaction with an agent. It can stop making progress for several reasons, and the webhooks feature (beta, header `managed-agents-2026-04-01`) reports each reason with a different event.

| Webhook event | State of the session |
| --- | --- |
| `session.status_idled` | The agent awaits input, such as a tool permission approval or a new user message. |
| `session.budget_reached` | The session reached its budget and paused. |
| `session.status_rescheduled` | A transient error occurred, and the session is retrying by itself. |
| `session.status_terminated` | An unrecoverable error ended the session, or the session was archived. |
| `session.deleted` | The session was permanently deleted. |

**Names.** The session's event stream calls the first state `session.status_idle`, without the final "d". The stream's `session.status_running` becomes the `session.status_run_started` webhook, which is sent on every transition to `running`, not just the first.

**Budgets.** Each budget value produces `session.budget_reached` once at most. Setting a different budget arms the event again.

**Termination.** Because archiving and unrecoverable errors share one event, `session.status_terminated` is not proof of failure. It is also the only signal for the end of a session's primary thread, including when the whole session is archived. The similarly named `session.thread_terminated` covers child threads only, and fires when one was archived or ran out of retries.

**Deletion.** After `session.deleted` no object is left to fetch, so the event is final. Sessions are stateful resources, and a transcript persists until you delete it. Managed Agents is not eligible for zero data retention (ZDR); the one exception is self-hosted Managed Agents under Legacy ZDR.